**Inference guide: what presence and absence prove in local session data**

Seeing a session, or failing to see one, supports fewer conclusions than it first appears. This guide covers the Compliance API local session endpoints, which return Claude sessions that run on users' machines and are available only to Claude Enterprise organizations.

**"The session is listed, so the user kept the conversation."** Not for Claude for Microsoft 365 or the Claude add-ins for Google Docs, Google Sheets, and Google Slides. Deleting a conversation there is a client-side action that the API does not reflect. No `deleted_at` field exists on local sessions, and the entry remains until retention removes it.

**"The session is listed, so every message is readable."** Listing requires just one captured call. Individual messages can be marked unavailable, for example when Anthropic's data-handling policies withhold their content.

**"The session is not listed, so it never took place."** A session that ended before capture started for the organization has no captured call and therefore no entry.

**"Older activity vanished overnight, so the sync is broken."** Check whether someone shortened the organization's custom conversation retention period. The endpoints stop returning activity older than the current period as soon as the setting changes. Raising the period later does not bring back content that has already expired, since each message is stored for the period that applied at its capture.

**"The lookup returned 404 Not Found, so the ID is wrong."** A request to `GET /v1/compliance/apps/sessions/local/{session_id}` gives the same 404 when the session does not exist, when it belongs to an organization the key cannot read (another parent organization included), when zero data retention is in effect for it, and when all its calls are past retention. The response offers no way to tell these apart.